# Decision Guide: Claude Code Metrics That Are Absent or Look Wrong

This guide follows the advice in `troubleshooting.md` from Anthropic's `anthropics/claude-code-monitoring-guide` repository, whose setup collects Claude Code telemetry with an OpenTelemetry (OTEL) collector and Prometheus.

**If nothing appears in Prometheus or Grafana after setup,** the first check is whether telemetry is enabled at all:

```bash
export CLAUDE_CODE_ENABLE_TELEMETRY=1
```

**If telemetry is enabled but Prometheus still shows no data,** three checks apply. Confirm that the Docker containers are running, verify that Prometheus can reach the OTEL collector, and look for firewall issues blocking port 4317. The first two checks use these commands:

```bash
docker-compose ps
curl http://localhost:8888/metrics
```

**If data arrives but the cost figures do not match what you expected,** the troubleshooting guide notes that cost metrics are approximations. Official billing is found elsewhere, depending on the platform:

- Anthropic API users check the Anthropic Console.
- AWS users check AWS Cost Explorer.
- Google Cloud users check GCP Billing.

**If none of these solutions resolves the issue,** run diagnostics with `claude /doctor` and report bugs with `claude /bug`. The official Claude Code Troubleshooting documentation and the Claude Code GitHub Issues are the places to check next. For a telemetry-specific problem, the troubleshooting guide adds three more actions: review the OTEL collector logs, check the Prometheus targets at http://localhost:9090/targets and verify the organization's firewall rules.